**What does Anthropic's claude-code devcontainer feature actually do, and does my container need anything first?**

The claude-code feature, published in Anthropic's GitHub repository anthropics/devcontainer-features, installs the Claude Code CLI globally inside a dev container. You turn it on with an entry under `features` in your devcontainer.json file:

```json
"features": {
    "ghcr.io/anthropics/devcontainer-features/claude-code:1": {}
}
```

It does have a prerequisite. Both Node.js and npm need to be available in the container for the feature to work, so plan where those two will come from when you add the claude-code entry to your configuration.